**I've been attaching uploaded PDFs to Claude requests in Ruby using document blocks. Now I've uploaded a picture. I assume it goes in a document block too, since it's the same Files API?**

Not quite. For an image uploaded through the Claude Files API, change the block's outer `type` from `"document"` to `"image"`. The `source` part stays exactly as it was. Here are both forms in the Anthropic Ruby SDK, where `file` is the object that `client.files.upload` returned:

```ruby
# a PDF
{ type: "document", source: { type: "file", file_id: file.id } }

# an image
{ type: "image", source: { type: "file", file_id: file.id } }
```

The image block goes in the user message's `content` array in `client.messages.create`, just as your document blocks do. Uploading with `client.files` and no beta header needs SDK 1.64.0 or later.